**What tells the Anthropic Java client to talk to Bedrock?**

*I see `AnthropicOkHttpClient.builder()` everywhere, but which line makes it go through AWS?*

The `.backend(...)` line does. Passing `BedrockBackend.fromEnv()` targets Amazon Bedrock's `bedrock-runtime` endpoint and uses the default AWS credential provider chain:

```java
import com.anthropic.bedrock.backends.BedrockBackend;
import com.anthropic.client.AnthropicClient;
import com.anthropic.client.okhttp.AnthropicOkHttpClient;
import com.anthropic.models.messages.MessageCreateParams;

void main() {
    AnthropicClient client = AnthropicOkHttpClient.builder()
        .backend(BedrockBackend.fromEnv())
        .build();

    var message = client
        .messages()
        .create(
            MessageCreateParams.builder()
                .model("us.anthropic.claude-opus-4-6-v1")
                .maxTokens(256)
                .addUserMessage("Hello, world")
                .build()
        );
}
```

Here the `us.` model prefix requests Claude's US regional endpoint, so send it to a covered region such as `us-west-2`. The latest SDK defaults to API version `2026-10-21`, which models numbered 4.6 or lower, such as Claude Opus 4.6, don't support on Bedrock. Pin an earlier SDK version to avoid a possible 400 error.